**Q: So we have a cleanup job that archives old credentials inside our vaults on Claude Platform on AWS, and I went straight for `ArchiveVault`. A colleague says that's wrong. Who's right?**

Your colleague is right. `ArchiveVault` authorizes archiving a whole vault. Any write to a single credential falls under the AWS IAM action `aws-external-anthropic:UpdateVault`:

| Operation | Route |
| --- | --- |
| Create | `POST /v1/vaults/{id}/credentials` |
| Update | `POST /v1/vaults/{id}/credentials/{id}` |
| Archive | `POST /v1/vaults/{id}/credentials/{id}/archive` |
| Delete | `DELETE /v1/vaults/{id}/credentials/{id}` |

Granting `UpdateVault` gives the job all four operations, not archiving alone. The mapping also limits wildcard denies: a policy denying `aws-external-anthropic:Create*`, `Delete*` or `Archive*` still allows credentials to be created, deleted and archived.